# How to trim test output with a PreToolUse hook in Claude Code

Custom hooks in Claude Code can preprocess data before Claude sees it. A hook that greps a 10,000-line log for `ERROR` and returns only the matching lines, for instance, reduces context from tens of thousands of tokens to hundreds. The steps below apply the idea to test runs, keeping the last 100 lines of output.

1. Install `jq`, which the script needs, and create the folder with `mkdir -p ~/.claude/hooks`.

2. Save this Bash script as `~/.claude/hooks/filter-test-output.sh`. It rewrites `npm test`, `pytest`, and `go test` commands and prints `{}` for anything else.

```bash
#!/bin/bash
input=$(cat)
cmd=$(echo "$input" | jq -r '.tool_input.command')

# If running tests, keep only the last 100 lines
pattern='^(npm test|pytest|go test)( [^;&|<>`$#\\[:cntrl:]]*)?$'
if [[ "$cmd" =~ $pattern ]]; then
  filtered_cmd="$cmd 2>&1 | tail -n 100"
  echo "$input" | jq --arg filtered "$filtered_cmd" \
    '{hookSpecificOutput: {hookEventName: "PreToolUse", updatedInput: (.tool_input + {command: $filtered})}}'
else
  echo "{}"
fi
```

3. Make it executable with `chmod +x ~/.claude/hooks/filter-test-output.sh`.

4. Register it in settings.json so that it runs before every Bash tool call:

```json
{
  "hooks": {
    "PreToolUse": [
      {
        "matcher": "Bash",
        "hooks": [
          {
            "type": "command",
            "command": "~/.claude/hooks/filter-test-output.sh"
          }
        ]
      }
    ]
  }
}
```

5. Run `/hooks` and confirm that the hook is listed under PreToolUse. For a second check, start Claude Code with `claude --debug-file ./claude-debug.txt` and ask Claude to run `npm test`. When the hook rewrites the command, that log file contains a `modified tool input keys` line that lists `command` and the other Bash input fields.